**Q: We haven't written an NDA playbook yet. Doesn't that mean /triage-nda won't run?**

It still runs. When no NDA playbook (your organization's own screening criteria) is configured, the triage-nda skill in Anthropic's Legal plugin tells Claude to proceed with reasonable market-standard defaults and to note clearly that defaults are being used. Mutual obligations are required unless the organization is only disclosing. A term of 2-3 years is standard, and up to 5 years is allowed for trade secrets. There should be no non-solicitation or non-compete provisions, and no residuals clause, or only a narrowly scoped one. Governing law should be in a reasonable commercial jurisdiction. The defaults also require the standard carveouts, meaning exceptions such as publicly available information.